`document-skills` and `example-skills` are the two Claude Code plugins offered by the anthropics/skills repository. The README gives a direct command for each one as an alternative to selecting it through `Browse and install plugins`:

```
/plugin install document-skills@anthropic-agent-skills
/plugin install example-skills@anthropic-agent-skills
```

Both commands are run in Claude Code, and either plugin can be installed this way.